**Q: What did Stairwell expect to happen with cyberattacks, and what were its plans for Claude?**

Ben Smith, VP of Engineering at the cybersecurity company Stairwell, forecast more attacks: "The number of attacks is only going to go up and our defenses have to get faster, automated, and better." At the time of Anthropic's case study, Stairwell planned to expand Claude's capabilities across its platform. Its aim, through its partnership with Anthropic, was for advanced threat detection to be accessible to all security professionals working to protect critical systems, instead of being limited to seasoned experts. The expansion was described as a plan, not as completed work.